**Q: I assumed that listing Zoom Phone common areas would take a separate list scope, different from the one for fetching a single common area. Is that how it works?**

No, the two calls share a scope. The partner-built Zoom plugin for Claude (in anthropics/knowledge-work-plugins) includes a granular OAuth scopes reference that maps Zoom endpoints to their permission strings, and it gives the same pair for "List common areas" and "Get common area details":

```
phone:read:common_area:admin
phone:read:common_area:master
```

The assumption is understandable, because other Zoom Phone groups in that reference do split the two. Call queues, for instance, are listed with `phone:read:list_call_queues:admin` and fetched individually with `phone:read:call_queue:admin`. Common areas use `phone:read:common_area` for both operations.